Caching is a latency lever for Claude API applications, but not a guaranteed win. It relates to time to first token, the delay before a response starts, because that delay includes reading whatever part of the prompt is uncached. Even so, the gain in seconds from caching can be too small to see. It is called a win only after a measurement on the actual workload shows that the wait fell and the project's eval shows that quality held.